**Azure Cognitive Services permission and "Allow public client flows"**

The **Azure Cognitive Services** permission on the app registration must be both granted and consented for Entra ID sign-in in Claude Desktop on 3P with Microsoft Foundry. It is the item to confirm when sign-in fails at the token step. With the device-code flow, also confirm that **Allow public client flows** is enabled. Open the registration under **App registrations** in the Microsoft Entra admin center.